`deniedMcpServers` and `deniedModels` are deny lists in Claude Code managed settings, the policy an organization deploys to developer machines. Neither fails closed (falls back to the most restrictive behavior) when its value is wholly invalid; Claude Code drops the value with a warning. A dropped `deniedModels` blocks no models until it is fixed. `deniedMcpServers` is dropped because denying every server would block servers the policy never named. An individual invalid entry, which for `deniedModels` means a non-string entry, is stripped and the rest of the list is enforced.